**`tail -f` on a Claude Code transcript**

`tail -f /path/to/transcript.jsonl | jq .` is the command that Anthropic's December 11, 2025 article on configuring Claude Code hooks gives for watching Claude work in real time. It follows the session's transcript, a JSONL file containing the full session history, and pipes it through jq. The path in the command is a placeholder. Every hook, meaning a shell command that Claude Code runs automatically on a session event, receives the real location in its `transcript_path` field.

```bash
tail -f /path/to/transcript.jsonl | jq .
```